Between meetings, a fund partner has time to read three sentences but not to open an attachment. She wants to know what she will receive when the weekly deal slide is finished. The final step of the S&P Global funding-digest skill, in the anthropics/financial-services repository, covers both the file and a brief message. Claude copies the final `.pptx` to `/mnt/user-data/outputs/` and shares it with the `present_files` tool. It then gives a verbal summary of 2–3 sentences. The summary opens on the pattern "Your digest covers X rounds totaling $Y raised across [sectors]." It calls out the single most notable deal along with its valuation, and it flags any concerning trends, such as down rounds or valuation compression.